Zero data retention (ZDR) eligibility extends to fast mode, the Claude setting that raises output tokens per second on supported models. The applicable endpoint is `/v1/messages` with `speed: "fast"`. Fast mode uses the same Messages API endpoint as standard requests, only with faster inference, and ZDR applies whichever speed is set. One qualification comes with the eligible status: restrictions apply to Covered Models.